An engineering manager at a game studio spends mornings copying status between separate conversations, shared files and several code repositories. He asks IT whether Claude can pull a project's strands together.

Claude Desktop on 3P has a managed-configuration key for this. `projectCoordinatorEnabled` ("Project coordinator", a boolean, since version 18.57950.1) lets Claude coordinate the organization's projects, working across threads, files, and repositories. It depends on `projectsEnabled`, the key that lets users group chats and tasks into projects, which must be on too.

```json
{ "projectsEnabled": true, "projectCoordinatorEnabled": true }
```

IT should also check `autoModeEnabled`. With that key on, project chats and their threads normally run in Auto mode, unless a user picks another mode.